Sofia's Python chatbot has a home-made dictionary that remembers which conversations moved from Claude Fable 5 to Claude Opus 4.8 after a safety block, plus code that tidies the switch markers in the history. It keeps breaking.

The Anthropic SDK's refusal-fallback middleware replaces both. It is configured once on a client with a list of fallback models and used with a `BetaFallbackState`; calls to `client.beta.messages` then look as usual:

```python
from anthropic import Anthropic, BetaFallbackState, BetaRefusalFallbackMiddleware

client = Anthropic(
    middleware=[BetaRefusalFallbackMiddleware([{"model": "claude-opus-4-8"}])],
)
state = BetaFallbackState()  # reuse across turns

with state:
    message = client.beta.messages.create(
        model="claude-fable-5",
        max_tokens=1024,
        messages=[{"role": "user", "content": "Hello, Claude"}],
    )
print(f"served by: {message.model}")
```

The middleware manages the `fallback` content blocks in conversation history. It also records the model that accepted the request in `BetaFallbackState`, so follow-up turns stay pinned to that model. Sofia must not combine it with the server-side `fallbacks` parameter, because the two are mutually exclusive.